**Q: Clearing and memory are both on, model is Claude Sonnet 5.6. What actually prompts Claude to write notes before old tool results vanish?**

On the Claude API, combining the memory tool with context editing (beta) generally gives Claude two cues. First, the memory tool instructs Claude to save its progress while working. Second, the API sends a warning as the context gets close to the clearing threshold, telling Claude to preserve important information before it is removed.

Your model gets only the first cue. The API does not send the pre-clearing warning on Claude Sonnet 5.6 or Claude Opus 5.6. Run your workflow long enough to trigger clearing and check whether Claude stored what it later needed. If a tool's results get lost, listing that tool in `exclude_tools` stops them from being cleared, though they continue to occupy context.